# Decision Guide: Where to Serve OAuth Metadata for a Claude Connector

Claude learns where a remote MCP server's users sign in by reading the server's protected resource metadata, a JSON document that names the authorization server. A developer has three ways to make discovery work, and the hosting platform usually decides among them.

**Point to the document from the `401` response.** The MCP server puts a `resource_metadata` URL in the `WWW-Authenticate` header of its `401`. That URL may be any HTTPS location that serves the JSON document, whether or not it shares an origin with the MCP server. Choose this on serverless or edge platforms that only route requests under a path prefix and can't serve `/.well-known/*` at the root, where it is the most reliable option.

**Let Claude probe the origin.** When the `401` carries no `resource_metadata` pointer, Claude tries two paths on the MCP server's origin, in this order:

1. `/.well-known/oauth-protected-resource/<your-mcp-path>`
2. `/.well-known/oauth-protected-resource`

Treat probing as a fallback and not as the primary design. It succeeds only when the platform serves `/.well-known/*` paths.

**Put both services behind one domain.** If you control the host of the MCP server and the host of the authorization server, an alternative is to serve the two behind a single custom domain. That domain must be able to route both `/.well-known/*` and your MCP path.

| Situation | Approach |
| - | - |
| Platform routes only under a path prefix | `resource_metadata` pointer to any HTTPS location |
| No pointer in the `401`, origin serves `/.well-known/*` | Probing works, as a fallback |
| You control both hosts | A single custom domain is an alternative |